Renata leads a small web team and wants Claude Code to fix a batch of bugs overnight, away from anyone's laptop, with a pull request ready for review in the morning. Before promising that to the team, she wants to know what it relies on.

A Claude Code cloud session, which runs in a cloud VM from a fresh clone of the repository, can do the overnight work, and it depends on GitHub. Two steps require GitHub: cloning the repository in Anthropic-hosted environments, and creating pull requests. Renata's plan uses both, so she should confirm that the project is on GitHub and that the code the task needs has been pushed there. The alternative, Remote Control, depends on something else: her computer staying on with the `claude` process running.